The basic Python pattern for a system prompt in the Claude API has two steps: define the prompt as a string, then pass it as the `system` argument of `client.messages.create`. A system prompt is guidance on how Claude should respond. This version sets up a math tutor that guides students to a solution step by step and does not answer their questions directly:

```python
system_prompt = """
You are a patient math tutor.
Do not directly answer a student's questions.
Guide them to a solution step by step.
"""

client.messages.create(
    model=model,
    messages=messages,
    max_tokens=1000,
    system=system_prompt
)
```